The `/pdf-viewer:open` command of Anthropic's PDF Viewer plugin (GitHub repository anthropics/knowledge-work-plugins) includes a rule about when not to use it. If the user just wants a summary or text extraction, Claude is told not to open the viewer and to use its native Read tool on the PDF path instead. The stated reason is that "The viewer is for interactive, visual workflows."